`MessageParam::with()` and `BetaMessageParam::with()` survive in the Claude API PHP SDK for API version `2026-10-21`. Each is a factory that returns an object of the class matching the `role` argument, such as `UserMessageParam` for `'user'`. Named-argument calls keep working untouched. Positional calls need an edit, because `role` has become the first parameter. Either swap `content` and `role`, or call `with()` on the role's own class, which has no `role` parameter.

```php
// Before
MessageParam::with('Hello, Claude', 'user');

// After
UserMessageParam::with('Hello, Claude');
```